To state when your team answered a Safety Case in Enterprise Frontier Safeguards (beta), write an ISO 8601 time that includes an offset. To state the format version, write the number `1`, the single value Anthropic accepts:

```json
"schema_version": 1,
"submitted_at": "2026-11-25T16:02:10Z"
```

Those two fields join `case_id` and `determination` as the four that every valid answer must contain. Room exists for two more, `policy_categories` and `verdicts`, and for nothing else. The JSON document governed by this closed list is the Safety Case response file, which reports your investigation's result to Anthropic.